An agency builds product-description generators for online shops, and every shop supplies its own Claude API key. The developer wants a single shared client, with the shop's key used only for that shop's call.

In the SDK versions for API version `2026-10-21`, the API key is sent as `Authorization: Bearer <key>`. A different key for one request therefore goes in `Authorization`, prefixed with `Bearer`, and `X-Api-Key` is no longer the place for it. The form depends on the language:

- Python: `extra_headers={"Authorization": f"Bearer {other_key}"}`
- TypeScript: ``headers: { Authorization: `Bearer ${otherKey}` }`` in the request's options
- PHP: set `Authorization` in `extraHeaders` to `"Bearer {$otherKey}"`
- Ruby: set `"authorization"` in `extra_headers` to `"Bearer #{other_key}"`

Go has a dedicated request option, so no header needs to be written by hand:

```go
client.Messages.New(ctx, params, option.WithAPIKey(otherKey))
```